**`fork` by language, and when it sends**

`thread.fork()` is spelled `thread.Fork()` in C# and Go, `$thread->fork()` in PHP and `thread.fork` in Ruby. In every Claude SDK, this message thread helper method (beta, header `message-threads-2026-08-12`) sends nothing when called. The first turn on the fork uploads the complete conversation as a new create request, after which fork and original no longer affect each other. The starting point is always the entire conversation, never an earlier response.